A `compaction` iteration is the additional sampling step in which the Claude Messages API writes a summary under threshold compaction (beta `compact-2026-01-12`). It contributes to both rate limits and billing. The response lists it in the `usage.iterations` array ahead of the main `message` iteration, and each entry has separate `input_tokens` and `output_tokens`:

```json
"iterations": [
  { "type": "compaction", "input_tokens": 180000, "output_tokens": 3500 },
  { "type": "message", "input_tokens": 23000, "output_tokens": 1000 }
]
```